**Invalid `gatewayInternalNetworks` values**

`gatewayInternalNetworks`, the managed Claude Code setting (v2.1.268 or later) that lists the public IPv4 blocks where a cloud gateway may sit, must be a list of strings in which every entry is valid. If one entry is invalid, or the value isn't a list of strings at all, `/login` names the problem and refuses new gateway sign-ins on that machine. The refusal lasts until the value is corrected.